After a long issue thread, Aisha and the Model Context Protocol (MCP) conformance maintainers still read the same sentence of the specification in opposite ways. She wants to know who can break the tie.

SEP-2484 (created 2026-03-27, status Final) expects most conformance test disputes to end in normal issue triage: the test is fixed, the spec is clarified, or the dispute is closed with rationale. Aisha's case is the fundamental kind, where the disputing party and the conformance maintainers cannot agree on what the spec means. Either party may then escalate unilaterally to the Core Maintainers for a ruling. Joint escalation is preferred, since the goal is to resolve the ambiguity rather than win an argument. A SEP's sponsor can use the same path when a scenario PR is blocked on non-technical grounds.